# Architecture Decision Record: One Receipt Reader, Several Clouds

**Context.** Our expense tool sends photos of receipts to Claude Sonnet 4.6 and stores the text it returns. The model suits the job's shape, because it takes text and images as input, answers in text, and has a context window of 1M tokens. Customers run on different clouds, so we need to reach the same model from more than one platform.

**Decision.** The model ID lives in each deployment's configuration and never in application code. Five of the six platforms share one string, and Amazon Bedrock is the exception.

| Deployment target | Value to configure |
| :-- | :-- |
| Claude API | `claude-sonnet-4-6` |
| Claude Platform on AWS | `claude-sonnet-4-6` |
| Microsoft Foundry | `claude-sonnet-4-6` |
| Claude Models on Google Cloud (Google managed) | `claude-sonnet-4-6` |
| Claude Models on Google Cloud (Anthropic managed) | `claude-sonnet-4-6` |
| Amazon Bedrock (`bedrock-runtime`) | `global.anthropic.claude-sonnet-4-6` |

On Amazon Bedrock the model is served from the `bedrock-runtime` endpoint through the InvokeModel and Converse APIs, and it takes a Bedrock-style ID there. Claude Platform on AWS is a separate entry in the table and keeps the short ID, so "the customer is on AWS" does not tell an engineer which value to use.

**Consequences.** Claude Sonnet 4.6 was released on February 17, 2026, and its status is now "Active (legacy)". It still serves requests, and it will not be retired sooner than February 17, 2027. That date is an earliest bound and not a scheduled shutdown. Anthropic advises considering a move to Claude Sonnet 5.6, the current Sonnet model, so we have opened a ticket to evaluate it. Because the IDs are in configuration, the evaluation can begin with a single deployment.